# Timeline of a sandbox in the OpenShell demo

This is the life of one NVIDIA OpenShell sandbox in the anthropics/claude-quickstarts demo for self-hosted Claude Managed Agents sessions.

**Before creation.** The script `on-work.sh` fills the `SESSION_ID` and `ENVIRONMENT_ID` placeholders in `policy.yaml`. Real IDs are needed because OpenShell matches method and path and ignores credentials: a wildcard would let sandbox code move data to any other session it had a credential for, even in another organization. The work ID in the last two allowed routes does stay a wildcard, so that reasoning also covers the heartbeat and stop of other work items in the environment.

**Creation.** The sandbox's name comes from the last 15 characters of the session ID, and a label carries the full ID.

**Start.** File rules lock in. Processes can open only the paths in `filesystem_policy`, unlisted paths are unreadable (`ls /` fails), and different rules require a new sandbox.

**While running.** Network decisions collect in a buffer of 2,000 lines per sandbox, held in the memory of the gateway, OpenShell's local service. Filesystem denials are not recorded. With the session ID in `$session`, read the decisions this way:

```sh
sandbox=$(openshell sandbox list --selector "session=$session" --names)
openshell logs "$sandbox" --source sandbox -n 500 | grep -E 'ALLOWED|DENIED' | grep -v SSH:
```

**Stop.** The last half second of the log is dropped.

**Deletion or gateway restart.** The log is gone in either case. Durable export is covered in OpenShell's logging docs.